Marta built a plugin for her translation agency, sent it toward Anthropic's directory, and has now decided to stop offering it. She can't remember whether she finished the form, whether it is waiting for review, or whether it went public, and she wonders if it is too late to pull it.

It isn't too late, because a plugin submission can be taken back at any stage from its page in the developer portal. Marta goes to claude.ai/directory/manage and opens the plugin from **Submissions**. The control she sees depends on how far the submission got:

* **Delete draft** appears for a draft she never submitted.
* **Withdraw submission** appears for a submission that is in review and was never published.
* **Delist plugin** appears in the page header's menu for a plugin that is live in the directory.